`com.anthropic.models.beta.messages` contains the beta-endpoint types of the Anthropic Java SDK for the Claude API, the ones used with `client.beta().messages()`. It includes `BetaMessage`, `BetaStopReason`, `BetaContextManagementConfig`, `BetaMcpToolset` and `BetaRequestMcpServerUrlDefinition`. The package also defines its own `MessageCreateParams`, which has no `Beta` prefix and is distinct from the non-beta class of the same name.

```java
import com.anthropic.models.beta.messages.MessageCreateParams;
import com.anthropic.models.beta.messages.BetaMessage;
import com.anthropic.models.beta.messages.BetaStopReason;
import com.anthropic.models.beta.messages.BetaContextManagementConfig;
```